**Is PubMed the only database Claude can search for a literature review?**

PubMed is the database that Claude Academy's literature review workflow requires, but it isn't necessarily your only option. To let Claude search research databases beyond PubMed, check the directory for more connectors. A connector links Claude to an outside tool or data source, as the PubMed connection does when it lets Claude search that full database. If the literature in your field is indexed somewhere else, look through the directory to see whether a connector for that database is listed.